**Q: If sec-default's early-run check fails, does every effect from my mod get blocked?**

No. In Claude Code, the sec-default mod checks whether a person's mod is carrying out a remembered model call before it is allowed, and a failure in that check refuses only what matched. With no match, no policy is read at all, except for a write where managed settings list a mod. Writes have one wrinkle. Where sec-default's own look at where a path leads tells nothing, the write counts as matched, unless the folder's list shows no link of that name.